**Removing a workspace from a service account in Go**

To drop a workspace from an organization's service account, the request is DELETE /v1/organizations/service_accounts/{service_account_id}/workspaces/{workspace_id}. Although the service account ID appears first in that path, the Anthropic Go SDK method expects the workspace ID as its positional string. That method is `client.Organization.ServiceAccounts.Workspaces.Remove`; its last argument is an `anthropic.OrganizationServiceAccountWorkspaceRemoveParams` value, and its result is `*anthropic.OrganizationServiceAccountWorkspaceRemoveResponse`.

```go
// body is an anthropic.OrganizationServiceAccountWorkspaceRemoveParams
res, err := client.Organization.ServiceAccounts.Workspaces.Remove(ctx, workspaceID, body)
```